**The examples I've seen for Claude's memory tool are about code review. Is it any use outside programming?**

Yes. The memory tool (`memory_20250818`) on the Claude API lets Claude write what it learns to files under `/memories` for future conversations, and that suits several other kinds of agent. A customer support agent can store user preferences and common issue resolutions. A research assistant can accumulate domain knowledge across sessions. A data analysis agent can remember dataset characteristics and the techniques that succeeded.

These applications appear in the Claude Cookbook tutorial for Claude Sonnet 4.6, dated May 22, 2025, which described memory as beta. Whatever the use, keep passwords, API keys and PII (personally identifiable information) out of memory files.